Someone who wants to learn where AI performs well, where it fails, and how to work with it effectively can find those topics gathered in one Claude Academy collection. Its material includes the 4D framework (Delegation, Description, Discernment, and Diligence), explainers on hallucination, sycophancy, and bias, and pieces on tokens and context. The name of this collection is AI Fluency.